`record-payment` is a skill in the Invoices & Payments for GoHighLevel plugin, which MakeBox lists in the Claude marketplace. It notes on a GoHighLevel invoice that the customer has already paid outside of that invoice, either in full or in part. Its description says to use it when someone reports being paid in cash, by check, by bank transfer or on another terminal.